# Troubleshooting: long-term Amazon Bedrock tokens after a Deny policy

These entries apply to Claude in Amazon Bedrock when an administrator has written an IAM policy that denies the `CallWithBearerToken` actions for tokens of type `LONG_TERM`. A bearer token, or Amazon Bedrock API key, replaces request signing with AWS credentials.

### A newly generated long-term token still works

Check where the policy is attached. On one IAM user, it covers only the tokens of that user. Each time someone generates a long-term token in the Amazon Bedrock console, the console creates a new IAM user for it, and that user falls outside a per-user attachment.

**Fix:** For a member account in AWS Organizations, attach the policy to the account as a service control policy (SCP). It then blocks the tokens of all IAM users in the account, new users included.

### People can still create long-term tokens

That is expected. The policy denies use of a long-term token and has no effect on generating one.

**Fix:** Add the separate policies that control generation. The Amazon Bedrock User Guide describes them in "Control permissions for generating and using Amazon Bedrock API keys."

### An SDK application keeps sending the blocked token

An application may have valid `AWS_ACCESS_KEY_ID`, `AWS_SECRET_ACCESS_KEY`, and `AWS_SESSION_TOKEN` values and still authenticate with the old token. When a `bedrock-mantle` SDK client is created without credentials, `AWS_BEARER_TOKEN_BEDROCK` takes priority over the AWS credential chain that includes those three variables.

**Fix:** Remove `AWS_BEARER_TOKEN_BEDROCK` from the environment so that the credential chain applies. Alternatively, pass credentials when creating the client, since those come ahead of everything else.